Hardcoded API keys and credentials in an Anthropic Cookbook notebook are caught by a detect-secrets scan. Two files shape the scan: `scripts/detect-secrets/plugins.py` holds the custom patterns, and `scripts/detect-secrets/.secrets.baseline` is the baseline it is checked against. Nobody has to start the scan separately, because it runs automatically as part of the command that also looks for technical issues:

```
python3 validate_notebook.py <path>
```

This command is the automated-checks step of the cookbook-audit skill in the GitHub repository anthropics/claude-cookbooks.